Framing cable removal as the completion of a technological transition begun decades earlier let a Lake Tahoe community group make its case without attacking past decisions. The group's mission statement declined to blame AT&T, said the company was "not a villain," and noted that reading the old Bell Labs Technical Journals had produced deep respect for the innovation the lead cables once represented. This collaborative philosophy belonged to the Tahoe Lead Removal Project, profiled in an Anthropic case study on Claude.